Stopping organization members from sending thumbs up / thumbs down feedback to Anthropic takes one change by a Claude Console Admin: toggling the feedback switch off. Allowing that feedback works the other way, with the Admin toggling the same switch on. In both cases the Admin goes to platform.claude.com/settings/privacy, the Data retention page, and uses the feedback switch under Usage data and feedback.